The wait tool entry is one of several places where an edit can fail preserved thinking's prefix check in a Claude API conversation with async tools (slow calls first answered with `status: "running"`). Adding that entry can fail the check, and so can editing it. A second case is editing a result that comes before a response with a thinking block. A third arises after a compaction summary: dropping or editing a call that was still running then, or that call's latest result before the summary. Other edits may fail too, and the consequence varies by model.